**How Mike Krieger verified a Python-to-TypeScript port, in sequence**

Mike Krieger, co-lead of Anthropic Labs, migrated a Python codebase to 165,000 lines of TypeScript with Claude Code. Anthropic's July 16, 2026 migration guide, which says the company's recent migrations used Claude Fable 5, Claude Opus 4.8 and dynamic workflows, highlights his verification method because many developers won't have a built-out or ported test suite. It went in this order.

**First: a comparison script.** Krieger had Claude create a small script that ran 7 real-world scenarios against both the new TypeScript port and the original Python codebase. The results from the two were diffed.

**Second: one agent per failure.** Every scenario that failed was assigned its own fix agent.

**Third: repetition to a clear stopping point.** The loop kept running until all seven scenarios passed.

**Fourth: a suite designed by Claude.** Krieger then went one step further. Claude designed its own end-to-end test suite and ran it autonomously overnight, fixing what broke.

**Fifth: four nights of re-runs.** The suite was re-run four nights in a row. According to Anthropic, this caught the "paper cuts" (small problems) that no scenario list would have predicted.

Anthropic draws a general lesson from the sequence: lacking a test suite does not block the step in which the new code's behavior is matched to the old. In the guide's words, "If you can't inherit a referee, have Claude build one. Your original codebase is the ground truth either way."